A move to a more powerful model was planned for the agent that helps Morgan Stanley's controllers investigate breaks, the finance term for records that don't match. When Anthropic wrote about it on December 18, 2026, the agent was in production and had been developed on Claude Sonnet 4.6. The model Morgan Stanley intended to switch it to was Claude Opus 5.5.